**Q: Our security reviewer wants evidence, not promises, about where the self-hosted Claude Managed Agents server sends traffic. What's a practical check?**

Use your egress proxy or firewall log. The server connects only to a documented set of destination types, such as your inference provider (the service that answers model calls), its database, the MCP servers and Git hosts that you allow, and optional services such as an OpenTelemetry collector or a secret manager.

First, write down which hosts your deployment uses for each of those destinations. Then search the log for any host that isn't on your list. Keep in mind that the set covers only the server. Workers, which run the agent's shell and file tools in sandboxes, have whatever network access you give their sandbox.